A developer working on the email-agent demo (anthropics/claude-agent-sdk-demos repository) may want the agent's interface to show structured data, such as a list of items with a running count, in a component that persists and that can change the data as well as show it. The demo covers this need with its UI State and Components System, which exists for creating persistent, interactive components inside the email agent.